A travel agency's platform team keeps its service passwords in one cloud secret manager. Its itinerary agents run on a self-hosted Claude Managed Agents server, and a developer has been sketching a script to copy the agents' stored logins out of the server's database into that manager.

For new credentials, the server can write there directly. By default it stores the secrets of vault credentials (the credentials kept in Managed Agents vaults) in its own database. Once the settings file has a `secret_store` section, the secret of each new vault credential goes to the external secret manager, under a name prefix reserved for the server. The database then holds only a reference.

```yaml
secret_store:
  type: aws_secrets_manager
  region: us-east-1
  prefix: cma-server/prod/
```

That block targets AWS Secrets Manager. Google Cloud Secret Manager, Azure Key Vault and HashiCorp Vault are also supported, each with its own `type` and fields.